**Defining a read-only analysis subagent in Python (Claude Agent SDK)**

To get a helper agent that studies a codebase without editing files or running commands, a Python program registers a subagent limited to Read, Grep, and Glob. The restriction lives in `tools=` on an `AgentDefinition`. That object is stored under its name in `agents=`, next to `allowed_tools=`, inside a `ClaudeAgentOptions` instance, which `query()` then receives as `options`. The imports are from the `claude_agent_sdk` package.

```python
from claude_agent_sdk import query, ClaudeAgentOptions, AgentDefinition

options = ClaudeAgentOptions(
    allowed_tools=["Read", "Grep", "Glob", "Agent"],
    agents={
        "code-analyzer": AgentDefinition(
            description="Static code analysis and architecture review",
            prompt="You are a code architecture analyst.",
            tools=["Read", "Grep", "Glob"],
        )
    },
)


async def main():
    async for message in query(prompt="Analyze the architecture of this codebase", options=options):
        if hasattr(message, "result"):
            print(message.result)
```